**My research pipeline leans on web fetch, tool search and the advisor tool. Do I have to strip tools out before moving it to Claude's batch API?**

Those three can stay. The Message Batches API supports tool use, including all server tools: web search, web fetch, code execution, MCP connectors, advisor and tool search. Batched requests can also carry vision input, system messages, multi-turn conversations and extended thinking. The exception on the tool side is Async tools, which aren't available in batch requests. If any request sets `status` on a `tool_result` block or includes the `wait_20261101` tool, it returns a validation error, so check the pipeline for those two.